**`bedrock:InvokeModel` and blocking a Claude model on AWS**

`bedrock:InvokeModel` is the action an AWS admin denies to block a Claude model from the start. The deny can be applied through an IAM policy or a service control policy. A model already in use needs a broader rule: the admin denies all Bedrock actions on that model's ARN. Both controls apply at the provider, outside apps such as Claude Desktop on a cloud provider or the Claude Code CLI.